Every Claude apps gateway is its own deployment with its own configuration. An organization can run several gateways, and each one is configured separately. This applies to OpenID Connect (OIDC) issuers, the identity provider endpoints that sign developers in: to serve more than one OIDC issuer, the organization runs separate gateway instances.